**Reinserting turns after threshold compaction: leave the thinking in?**

*I pause after threshold compaction on the Claude API and put my recent turns back. The model has preserved thinking, so I figured the thinking blocks carry over with them.*

They don't. With compaction at a token threshold (beta), turns you reinsert after the pause do not keep their thinking on models with preserved thinking. You have two ways to handle it. Strip the thinking from those turns before reinserting them, or let the API drop it with this setting:

`prefix_mismatch_behavior: "drop_block"`

If your application must keep recent turns together with their thinking, choose compaction on demand, also in beta. There you request the summary yourself, and kept turns can hold on to their thinking under certain conditions.